**Planning an MCP tool that returns a lot of data**

An internal tool that exports every ticket from an issue tracker in one call can produce more data than an agent's server will take. With self-hosted Claude Managed Agents, your server connects to Model Context Protocol (MCP) servers from inside your network and refuses what one sends back once the size passes a fixed point. That point is 8 MiB: a response over it is refused, and the agent's model gets an error where the tool's result would have been.